A warehouse assistant in Go runs one stock lookup for Claude and then quits, so conversations needing further lookups end early. The program needs a rule for when to continue and when to stop.

The tool-calling pattern for the Anthropic Go SDK is a loop. Each pass sends the conversation with `Tools`, records Claude's reply, and gathers one result per `anthropic.ToolUseBlock` (a request to run a tool).

```go
for {
	message, err := client.Messages.New(context.TODO(), anthropic.MessageNewParams{
		Model:     anthropic.ModelClaudeOpus5_6,
		MaxTokens: 1024,
		Messages:  messages,
		Tools:     tools,
	})
	if err != nil {
		panic(err)
	}
	messages = append(messages, message.ToParam())

	toolResults := []anthropic.ContentBlockParamUnion{}
	for _, block := range message.Content {
		if variant, ok := block.AsAny().(anthropic.ToolUseBlock); ok {
			out := runTool(block.Name, variant.JSON.Input.Raw())
			toolResults = append(toolResults, anthropic.NewToolResultBlock(block.ID, out, false))
		}
	}
	if len(toolResults) == 0 {
		break
	}
	messages = append(messages, anthropic.NewUserMessage(toolResults...))
}
```

`runTool` stands for the app's own dispatcher, returning a string. An empty `toolResults` slice ends the loop; otherwise all results travel back in a single user message.